Working with AI in a way that is effective, efficient, ethical, and safe is something Claude Academy teaches through a structured approach known as the 4D framework. A person who wants to learn that approach should look in the "Claude for personal use" collection, in the group titled "Build your AI fluency," for AI Fluency: Framework and foundations.